**`pattern=first_message_rewritten` and the drop entry**

`pattern=first_message_rewritten` is what the Claude API's diagnosis header should name on the third request of the `drop_block_probe.py` self-test, where the Python probe resends a freshly minted thinking block after editing the first user message. The response body should hold one `input_transformations` entry:

```text
{"type": "thinking_dropped", ...}   reason: "prefix_binding_mismatch"
```

Together they show that preserved thinking, the check used by models such as Claude Fable 5.2, noticed the edit. The header is expected on the Claude API specifically, and the probe sends the `thinking-binding-controls-2026-08-01` beta.